**Catching regressions after a config change**

Turning on a sub-agent, one of the workers a main agent can call, might make some of an agent's answers worse. Spotting such a regression takes a fixed set of 5–10 prompts that span the jobs the agent is meant to do. Rerun the set whenever the config changes and mark each result pass or fail by hand. This manual check is the basic evaluation method that Anthropic's Agent SDK workshop suggests for agents written with the Claude Agent SDK for Python.